# Effort caps and starting levels in Claude Desktop on 3P

An effort level is the amount of thinking Claude puts into a response. Higher levels produce more thorough answers, but they take longer and use more tokens. In Claude Desktop on third-party (3P), users choose the level with the **Effort** control in the model picker, and administrators shape that choice with two keys.

The first key is `maxEffort`, a ceiling that belongs to one model's entry in `inferenceModels`, the list of models that the picker offers. It holds in both the Claude tab and the Code tab, and the **Effort** control leaves out every level above it. Five values are accepted: `low`, `medium`, `high`, `xhigh` and `max`. The picker labels `xhigh` as **Extra**. A value that Claude Desktop doesn't recognize caps the model at low. When Anthropic's recommended level for a model is higher than the ceiling, the model starts at the ceiling.

The second key is `defaultModelEffort`, which is a starting point and affects the default model only. It replaces that model's recommended level, while other models keep theirs.

```json
{
  "inferenceModels": [
    { "name": "claude-sonnet-5", "maxEffort": "medium" },
    "claude-opus-5"
  ],
  "defaultModelEffort": "high"
}
```

Here `claude-sonnet-5` is the default model because it comes first. The requested `high` is above its cap of `medium`, so Claude Sonnet 5 starts at the nearest lower level that it offers. The same fallback applies when the default model doesn't offer the requested level at all. `claude-opus-5` isn't affected by `defaultModelEffort`.

An explicit list isn't required for `defaultModelEffort`. The key also takes effect when `inferenceModels` is unset and model discovery fills the picker from the provider's model list. The same is true of `alwaysStartWithDefaultModel`, the key that starts new conversations on the default model.